**Plugins (Cowork and the Claude Agent SDK)**

Plugins, in Anthropic's description, turn Claude into specialized agents for every role and department. Anthropic calls them simple, portable file systems that the customer owns. A plugin is not tied to one surface: it works across Cowork and across anything built on the Claude Agent SDK. Anthropic says this portability makes it easy to create private plugin marketplaces, both across a company's teams and together with industry experts.